**Q: My Claude Code mod needs to see every tool Claude uses. Will it miss the calls that subagents make, or MCP tools?**

No. Register a hook, which is an event handler function, on the `tool.call` event. Claude Code fires `tool.call` when it is about to run a tool, and that includes calls a subagent makes and calls to MCP tools. The hook sees the call before the tool runs, so it can refuse the call, change its arguments, or let it through unchanged.

This JavaScript hook lets everything through and logs the tool's name:

```javascript
on('tool.call', async ($, e, next) => {
  $.ui.log('Claude is about to use ' + e.tool)
  return next(e)
})
```

Here `$` is the mods API, `e` is the event, and `next` is the next handler in the chain.